**`always_ask` or `auto`? I need something that stands in for my old tool hooks.**

It depends on the kind of tool. For custom tools in Claude Managed Agents (beta), your client sees every `agent.custom_tool_use` event before it responds, so logic from the Claude Agent SDK's `PreToolUse` and `PostToolUse` hooks goes in that handler.

Built-in tools run inside the session sandbox, so the permission policy decides what you see. With `permission_policy: always_ask`, your client reviews every call and answers the paused ones with `user.tool_confirmation` events. With `auto`, the server evaluates each call, and any call that it evaluates as safe runs without reaching your client. If your hooks had to see every built-in call, `always_ask` is the match.